**Okay, I'm fairly new to all this. If I install the Elixir LS thing for Claude Code, what's supposed to actually get better for me?**

According to its Claude marketplace listing, the Elixir LS plugin brings three improvements: more accurate code suggestions, better error detection, and a richer understanding of your Elixir and Phoenix codebases. These are the listing's own claims. It attributes them to what Claude Code gets from ElixirLS, the Elixir language server the plugin integrates: real-time compiler diagnostics, code navigation and language-aware analysis. Phoenix is included because the plugin supports `.heex` Phoenix HEEx templates as well as `.ex` and `.exs` files.